A backup plan for self-hosted Claude Managed Agents on Kubernetes has to cover one key as well as the data. Credentials that the server stores are encrypted, and a restored database depends on the same key. It is generated with `openssl rand -base64 32`, printed with `echo "$ENCRYPTION_KEY"`, and should be copied somewhere outside the cluster. In the cluster it is `CMA_STORE__CREDENTIALS_ENCRYPTION_KEY`, stored in the Secret `cma-server-keys` next to `CMA_SERVER__API_KEY`, which comes from `openssl rand -hex 32`.